A lookback window of 2 business days is the setting to use for scheduled exports and SIEM (security information and event management) alerts that track Anthropic employees' views of covered content. An integration that assumes real-time arrival can miss records, since a view may take that long to show up in the Compliance API feed. The window matches the delivery time for Access Transparency events such as `anthropic_access`.